**Q: I figured deleting a chat never touches the slide decks Claude made in it. Is that safe to assume in Claude Desktop for Claude for Government?**

It isn't. The outcome depends on the confirmation that appears when you delete the conversation, so read it first. If it mentions artifacts or is titled **Delete chat**, the designs and decks made in that conversation are deleted too. There is one exception: in Claude Desktop 20.3155.0 or later, the ones you also changed in another conversation are not deleted. If the confirmation neither mentions artifacts nor has that title, your designs and decks stay on the **Artifacts** page, which you open from the sidebar. This applies to both Design and Slides, which are in beta.